**Code review: a wrapper script moved to Claude Models on Google Cloud (Anthropic managed)**

Chinonso Waweru adapted a shell wrapper around the `ant` CLI so it would reach the Anthropic-operated Claude API through Google Cloud. The submitted version:

```bash
ant auth login
export ANTHROPIC_WORKSPACE_ID="wrkspc_..."
export ANTHROPIC_BASE_URL="$GATEWAY_URL"
export ANTHROPIC_GOOGLE_CLOUD_PROJECT="my-project"
ant auth status
```

Faisal Lee's comments:

1. `ant auth login` has no role on this platform. Sign in with `gcloud auth application-default login`.
2. `ANTHROPIC_WORKSPACE_ID` has to go, as would a `--workspace-id` flag. Either makes `ant` attach a header that this platform refuses. The workspace belongs in `ANTHROPIC_GOOGLE_CLOUD_WORKSPACE_ID` or `--google-cloud-workspace-id`, just as the project may come from the variable already there or from `--google-cloud-project`.
3. `ANTHROPIC_BASE_URL` is ignored here, and so is `--base-url`. An override would use `ANTHROPIC_GOOGLE_CLOUD_BASE_URL` or `--google-cloud-base-url`. Whatever address is set that way is handed the Google token, so a stale value should be cleared.
4. The script should run on the latest `ant`, 1.43.0 or later. A release older than 1.39.0 disregards the Google Cloud settings and might send traffic to the Claude API.

The revised script:

```bash
gcloud auth application-default login
unset ANTHROPIC_WORKSPACE_ID ANTHROPIC_GOOGLE_CLOUD_BASE_URL
export ANTHROPIC_GOOGLE_CLOUD_PROJECT="my-project"
export ANTHROPIC_GOOGLE_CLOUD_WORKSPACE_ID="wrkspc_..."
ant auth status
```